A project status page has a shareable copy and a local one. The shareable copy is the published artifact, while the latest render stays on the user's own machine together with the project's config, inside the plugin's data directory. This is how per-project state is handled by project-artifact, a plugin in Anthropic's `claude-plugins-official` repository.